**What `Advisor set to` means in Claude Code**

The message `Advisor set to`, followed by a model name, tells a Claude Code user that a model has been chosen for the deprecated advisor tool, which gives Claude a second model to consult during tasks. The choice normally carries over to later sessions because it is written to `advisorModel` in user settings, though in some cases it holds for the current session alone. The message comes from the `/advisor` command, which shows a picker of available models when given no argument and accepts a model name otherwise:

```
/advisor opus
```